The `kid` field in the header of a Claude Code self-hosted session token identifies which key in Anthropic's JSON Web Key Set (JWKS) signed it. Anthropic rotates these signing keys periodically and leaves older keys in the set long enough for the tokens they signed to keep verifying, so don't pin a single key. When a token's `kid` is missing from your cached set, refetch the JWKS once before rejecting the token: after a rotation, new tokens use a key your cache hasn't seen. Self-hosted environments are in public beta on Team and Enterprise plans.